**How do I stop one shell command in a skill from running, and does that break the whole skill?**

Use a `PreSkillShellCommand` hook (Claude Code v2.1.332 or later), which runs before each injected command, a shell command that runs while a skill loads. Your script can block in three ways: exit with code 2, return `permissionDecision: "deny"`, or return a top-level `decision: "block"`:

```json
{
  "decision": "block",
  "reason": "Destructive command blocked by hook"
}
```

The skill still loads. Where the command's output would have gone, Claude reads `[not run: blocked by hook: <reason>]`. Use a `command`, `http`, or `mcp_tool` hook that isn't async, because an async hook can't block.